**I'm a heavy QuickDesign user and already live in Claude Code. Is the MCP connector the main way in, or should I stay on the CLI?**

Stay on the CLI. The QuickDesign skill treats the CLI / Claude Code surface, meaning the `quickdesign` binary on your machine, as the canonical path for power users, and every existing skill rule applies there as written. It describes the MCP path, the remote server at `https://app.quickdesign.io/api/mcp`, as "a strict subset of capabilities for users who can't or won't install the CLI". The skill says the CLI covers all 25 tools while Phase 1 of the MCP rollout ships 10, and that anything using credits, such as image or video generation, is currently CLI-only.